"By the end of this cookbook, you'll be able to..." is the phrase that opens the list of two to four learning objectives in an Anthropic Cookbook. Each bullet uses an action verb (Build, Implement, Deploy and the like), names a specific capability and gives its context or constraints. The same introduction needs a 1-2 sentence problem hook and a 1-2 sentence account of why it matters, and may add a single sentence on broader applications. The cookbook-audit skill in anthropics/claude-cookbooks sets these introduction requirements.